**`error.details.error_code` and `error.type` on streaming calls**

`error.details.error_code` and `error.type` are the two fields that identify an error arriving mid-stream from the beta Claude Messages API. A client uses `error.details.error_code` if the error has one, and `error.type` if not. They are needed because the response status is already 200 once the stream has started, so a later error comes through the stream with no status of its own. The HTTP statuses attached to error codes apply only when the API rejects the request before streaming starts.